A screenwriting assistant hands a half-written scene from a refused request to a second model to finish. The developer picked the lenient retry setting, assumed it never fails, and is surprised by 400 errors.

This is fallback credit redemption on Claude Platform (beta, `fallback-credit-2026-07-01`), where a refusal's token can let a retry continue the partial output. Its `best_effort` mode usually serves a retry at the normal price when a token check fails, but continued responses are a special case. If the token fails on a continued response, `strict` mode returns a 400 error, and `best_effort` does too on models that reject prefill, meaning a supplied start of the assistant's reply.

Continuing a request that can't be continued returns a 400 error in both modes. For that reason `usage.fallback_credit` never reports the reason `continuation_excluded`, so her code needs a 400 handler and no branch for that value.